`client.beta.sessions.events.stream` in the Python SDK opens the event stream of a Claude Managed Agents session. Passing `event_deltas=["agent.message"]` opts that connection into live previews of agent text, so text arrives in pieces while the model is generating, ahead of the buffered `agent.message` event. The method sits in the SDK's `beta` namespace.

```python
stream = client.beta.sessions.events.stream(
    session_id=session.id,
    event_deltas=["agent.message"],
)
```